**Q: I'm new to Anthropic's commerce agents repo and saw something called performance-insights. What is it for?**

It is one of the merchant agent's skills in Anthropic's GitHub repository anthropics/commerce-agents, stored at `merchant-agent/skills/performance-insights/SKILL.md`. The merchant agent is the one that a business's staff use to run the back office. The skill covers explaining performance beyond the snapshot of headline figures: why a metric moved, which segment drove it, pace against a comparable, and progress against stated goals. It also covers breakdowns of sales, traffic, conversion or their equivalents. Its description sets a limit as well: the skill is not needed when the snapshot's headline figures and prior-period change already answer the question.